`experimental-claude-tag-2026-10-21` is the beta header that goes with changing, through an API, which plugins a Bundle loads into Claude's Slack sessions. An organization that is not on Claude Enterprise has no access to that capability, and for those that do, its status is beta. The header and the Enterprise restriction belong to the Claude Tag API, where the Bundle plugins endpoints live.